**I can find plenty about zero data retention for Claude's prompt caching, but what is its standing on HIPAA specifically?**

Its HIPAA status is Eligible. Prompt caching, the Claude Platform feature that lets the API resume from a cached prompt prefix to cut processing time and cost, is eligible for HIPAA readiness. The endpoint this applies to is `/v1/messages`, the Messages API endpoint, where you opt in to caching with `cache_control` at the top level of the request or on blocks. HIPAA and zero data retention (ZDR) are listed as two separate statuses. Prompt caching is eligible for ZDR as well, and the ZDR status carries the condition that restrictions apply to Covered Models.